Jeff Rubin, who led Syracuse University's Claude rollout, is optimistic about AI in education. He said that talking with psychologists, education PhDs and people who have studied cognitive behavior showed his team a real opportunity. Rubin also acknowledged risks and real concerns, which call for guidelines and guardrails. Institutions, he argued, can either ignore AI or prepare students to succeed and teach faculty to use it effectively, because "AI is going to be a life skill. Not just a career skill."